**When no lot was recorded**

Incomplete traceability, such as a missing lot record or an operation that was never stamped, is a reason to widen the scope treated as suspect and to explain in the output why the widening was needed. Shrinking the scope so that a number looks better is ruled out. This instruction to skills comes from Anthropic's Claude for Manufacturing plugin, in its shared guidance called "Absent is not zero, and stale is not current."